Priya keeps her team's code on Bitbucket Cloud and pushes over SSH. She put `bitbucket.org` on the list of destinations that Claude Code's sandboxed commands may reach without asking, yet connections to Bitbucket's SSH host still aren't pre-approved.

The cause is how `sandbox.network.allowedDomains` matches names. In Claude Code, a domain entry without a wildcard matches only the exact host it names. Bitbucket Cloud's SSH host is `ssh.bitbucket.org`, a different host, so `bitbucket.org` doesn't cover it.

To match a domain together with its subdomains, she lists both the bare domain and a wildcard entry, following the pattern `example.com` plus `*.example.com`:

```json
{
  "sandbox": {
    "network": {
      "allowedDomains": ["bitbucket.org", "*.bitbucket.org"]
    }
  }
}
```

The first string matches the exact host, and the second matches subdomains such as `ssh.bitbucket.org`.